To tell which kind of final result the TypeScript Agent SDK produced, look for a message with `type: "result"` and read its `subtype`. The value `"success"` selects one shape. Any of `"error_max_turns"`, `"error_during_execution"`, `"error_max_budget_usd"` or `"error_max_structured_output_retries"` selects the other, the error shape. These two shapes are the success arm and error arm of a union type named `SDKResultMessage`.

```typescript
import { query } from "@anthropic-ai/claude-agent-sdk";

for await (const message of query({ prompt: "Hello" })) {
  if (message.type === "result") {
    console.log(message.subtype);
  }
}
```